The `streamStreaming` method, reached through `client.beta().sessions().events()` in the Anthropic Java SDK, takes the ID of a Claude Managed Agents session and returns that session's events as a server-sent events (SSE) stream. Managed Agents calls live under the SDK's `beta()` namespace. The returned stream is declared as the resource of a try-with-resources statement, and everything that reads from it goes in the body.

```java
try (var stream = client.beta().sessions().events().streamStreaming(session.id())) {
    // send the user message, then read events from stream
}
```

Only events that happen after this call opens the stream are delivered on it.